Miguel, a research analyst with a newly built Debian 12 desktop, wants to hand Claude a long, multi-step job instead of chatting back and forth. When he tries, the app shows: "Cowork requires hardware virtualization (KVM)".

He has found the right feature. Cowork is the part of the Claude desktop app meant for longer agentic work. In the Linux app, which is in beta, Cowork runs those tasks in a virtual machine that the desktop app hosts with QEMU and KVM. That virtual machine depends on hardware virtualization, and the message appears when it isn't turned on.

The fix is in the computer's firmware settings, where Miguel turns hardware virtualization on. Cowork on Linux has further requirements: the QEMU and UEFI firmware packages, and membership in the `kvm` group. The app checks all of them once, at launch.